Concept testing can stall while a team waits for the person who knows how to wire frames by hand. In Claude Cowork, every designer can instead turn a spec into a clickable HTML build by one common method, using the same component map, data fixtures and wrapper page. What makes this possible is sharing the team's customized version of `/design-handoff`, the skill that ships with the Design plugin.